Claude Opus 4.8 showed notable improvements in biology benchmarks, Anthropic says on its Claude for Life Science Teams page. The benchmarks that Anthropic names include BioPipelineBench, single-cell RNA analysis and structural biology. Anthropic makes the claim under the heading "Built for scientific complexity," where it also describes using Claude to analyze genomic data, synthesize hundreds of papers and design experiments.